A tour-bus company runs route planning and driver messaging as separate agents on one server. A developer started patching outbound requests to mark which agent and which job each model call belongs to.

That marking already happens when self-hosted Claude Managed Agents uses the Claude API to answer its model calls. Each model call carries up to three headers holding IDs that your server generated:

- `anthropic-managed-agents-session-id`: the session that the call serves
- `anthropic-managed-agents-agent-id`: that session's agent
- `anthropic-managed-agents-environment-id`: that session's environment

With them, Anthropic can attribute usage to a session, an agent, or an environment. There is nothing to enable, and no setting turns the headers off. Code that reads them should allow for fewer than three on a call. Under any inference provider other than the Claude API, the server never sends them.